A **Beta** badge, the words **Beta token**, or a missing **Connect tokens** section on an MCP tunnel's page in claude.ai each point to the same conclusion: the tunnel is a research preview tunnel. Claude Enterprise operators who see any of them should hold off on swapping the connect token, the credential that the tunnel client reads at startup, until they have read the guidance on upgrading from research preview. A leak is the exception, and it goes to the leaked-credential response.